Beatriz, a site reliability engineer, changed a Claude Code setting, saved the file, and saw no difference. She edited it twice more, assuming a typo, and the behavior stayed the same.

When a Claude Code setting doesn't seem to apply, the usual reason is that something is overriding the value: either another scope or an environment variable. Settings merge across managed, user, project, and local scopes. Some settings can also be set through command-line flags or environment variables, and these form another override layer.

Beatriz should look beyond the file she edited. Running `/status` in a session lists the active settings sources, including whether managed settings are in effect. She should also check the environment variables in her shell and any flags used to launch Claude Code.